**What if the error response isn't JSON?**

*My own draft calls `response.json()` on failures and blew up on an unparseable body. How does Anthropic's Python refresher for Linked billing tokens avoid that?*

It reads error responses through a small helper that always returns a dict:

```python
def error_body(response: httpx2.Response) -> dict:
    try:
        body = response.json()
    except ValueError:
        return {}
    return body if isinstance(body, dict) else {}
```

Two cases produce an empty dict: `response.json()` raises `ValueError`, or the body parses to something other than a JSON object. The sample (Claude Platform OAuth, beta) relies on this helper for two checks. One looks for top-level `"type": "error"` to recognize a `503` refusal, which also needs a `retry-after` header. The other looks for `"error": "invalid_grant"`. On a non-JSON response both lookups find nothing and the refresh logic continues.